An administrator who has a new Plugin's files ready and wants the organization to own it uploads those files over the Claude Plugins API. One `multipart/form-data` request creates both the Plugin and its first version. The files travel as `files[]` parts, while `marketplace_id` and `release_notes` may be added or left out. The endpoint that does this is Create Plugin, `POST /v1/organizations/plugins`. It works for Claude Enterprise organizations, but not for those with HIPAA readiness enabled and not for Claude Console organizations.